Not every observability setup takes traces at the default path, which for the Claude API is the **OTLP endpoint URL** plus `/v1/traces`. If yours uses a different path on the same host, say `https://gateway.example.com/custom/traces`, give the Claude OpenTelemetry destination that whole URL. A different host won't do, because the two URLs must share one. To enter it, open the **Traces** section, expand **Advanced**, and use the optional **Traces endpoint URL** field.